Server-side fallback, which has the API retry a refused request on another model and return one response, is in beta on select models. It is offered only through the Messages API, on two platforms: the Claude API and Claude Models on Google Cloud (Anthropic managed). Managed Agents doesn't have it. For a platform outside these two, client-side fallback, where the SDK performs the retry, is the alternative.